The eval set for a parcel-tracking chatbot has 80 questions, but the revised prompt was only run on 72 of them, all of which the baseline also covered. The developer writing the comparison is unsure which count to report and when to call the gain real.

In the hillclimb state schema (v2), the format behind hillclimb eval reports, the per-case comparison of a variant with its baseline is a `PairedDelta`. Its `n` counts only cases present in both variants, which here is 72. Its `significant` boolean is true when the confidence interval from `ci_lo` to `ci_hi` excludes zero:

```json
{ "mean": 0.08, "ci_lo": 0.02, "ci_hi": 0.14, "n": 72, "significant": true }
```

Had the interval run from -0.01 to 0.14, `significant` would be false. The report renderer uses that flag to gate cell heat-tinting, leaving within-noise cells neutral.